The Robin (Workplace) listing states two safeguards for how Claude behaves inside the integration with the Robin workplace platform. According to the listing, Claude confirms before booking, changing or cancelling anything. It also always shows a draft's changes before publishing to the live floor plan, a draft being a set of proposed seat assignments kept apart from that live plan.